A developer filling in the `.env` file for a Zoom Video SDK app has to know which keys are required, what each key does and where each value comes from. Those three questions are answered for every standard key in a table at `skills/video-sdk/references/environment-variables.md`. That file belongs to the video-sdk skill of the Zoom plugin, found in the `partner-built/zoom-plugin` directory of the anthropics/knowledge-work-plugins repository.